Warp, according to its Claude Marketplace listing, is an open platform for building and running cloud software factories, which are arrangements of specialized agents that automate engineering workflows. The listing names three ways a team customizes its infrastructure in Warp: it defines factories as code, it uses any model or agent harness, and it connects the tools and environments it already has.